**Q: Claude Desktop's helper error says `ssh seems unable to start it, though Claude can`. I figured I'd keep retrying my SSH connection until it goes through. Any harm in that?**

Yes, so stop retrying. Each attempt can send empty passwords to the host, and those can count toward an account lockout. Wait until an admin has made the fix.

That message appears on the `What failed:` line of the card "Claude's SSH sign-in helper isn't working on this computer". The helper is the program that shows the OpenSSH client's prompts. Your admin needs to change the application control policy so that `ssh` may start it. On macOS and Linux, the program to allow is `claude-ssh-askpass`. On Windows, it's the program shown on the `Not working:` line under **View details**.